**Interview question with a model answer: an assistant on Claude Mythos 5.2 feels slow**

*Prompt to the candidate:* "Your verified organization runs a chat assistant on Claude Mythos 5.2 through the Messages API. Users want quicker replies. What options do you have?"

*A strong answer covers three levers.*

**Effort.** Claude Mythos 5.2 uses adaptive thinking, in which the model decides how much to think, and it is always on. The developer steers it with the effort parameter. On the Claude API that parameter defaults to `high` for Claude Mythos 5.2 and Claude Fable 5.2, while Claude Opus 5.6, Sonnet 5.6 and Haiku 5.5 default to `medium`. Thinking effort is one of the factors behind actual latency, along with prompt length and output length, so it is worth examining first.

**Fast mode.** Claude Mythos 5.2 can deliver faster output in Messages API requests through fast mode. The candidate should mention the cost: it carries premium pricing.

**A different model.** Relative to the current lineup, Claude Mythos 5.2 is rated Moderate for latency. Claude Sonnet 5.6 is rated Fast at $2 input and $10 output per million tokens, with an October 2026 knowledge cutoff. Claude Haiku 5.5 is rated Fastest, starting from $0.10 and $0.50, with a June 2026 cutoff.

*Weak answers.* Proposing to switch thinking off misses that it is always on for this model. Proposing a smaller `budget_tokens` value confuses it with extended thinking, the manual mode of earlier models. Assuming that effort exists everywhere is also wrong: a model with no listed default effort does not support the parameter.